The docx skill tutorial, `docx-js.md`, belongs to the resume-generator demo in the anthropics/claude-agent-sdk-demos repository. It tells Claude always to build lists with the `numbering` config of the `docx` JavaScript library and never to use unicode bullets. According to the tutorial, unicode bullets create fake lists that don't work properly, whereas the numbering config with `LevelFormat.BULLET` produces real Word lists. Both of these patterns are marked as wrong:

```javascript
// new TextRun("• Item")           // WRONG
// new SymbolRun({ char: "2022" }) // WRONG
```